Fetching a pull request's diff automatically from its URL, and checking CI status and test results, are two review steps that Anthropic's Engineering plugin adds under one condition: a source control connector must be connected. The instruction comes from the code-review skill in the anthropics/knowledge-work-plugins repository, which writes that connector as the placeholder `~~source control`.